"Put the charge code on your Claude project before Monday," says the message from finance. Lucia, an event planner, isn't an administrator and assumes that she must file a ticket with IT.

She can do it herself with project tags, available in beta on Claude Enterprise plans. An owner creates the tag, a category such as `cost_code`, and anyone with "Can edit" access to a project can then add it:

1. Open the project.
2. Under Tags, click "Add tag."
3. Select the tag, then pick or enter a value, such as `CC-1042`.

She picks from a list if the owner chose "Predefined values only," and enters her own if the owner chose "Any value." Tag names and values are visible to all users in the organization, so whatever Lucia types should contain no sensitive information.